The plan brief of the math-proof plugin's siege skill sets a reading order for the judge, the sub-agent that plans each round. First come five items: the problem, the judge's running notes, the running summary, the claims ledger and the index of queries. The previous round's result files follow after those. Each file is to be read once, and in full.